# Setup time and run time in Claude Managed Agents

Code written for the Claude Agent SDK does its configuration and its execution together: each run constructs `ClaudeAgentOptions(...)` (TypeScript: `options`) and then starts `async with ClaudeSDKClient(...)` or `query(...)`. Claude Managed Agents, in beta under the header `managed-agents-2026-04-01`, divides this work into setup calls made once and a call made per run.

**Setup calls.** An *agent* holds the model, system prompt, and tools. One call to `client.beta.agents.create(...)` produces it, and the server persists and versions it. An *environment* is made with `client.beta.environments.create(...)`. Both objects are reused across sessions.

```python
agent = client.beta.agents.create(
    name="Task Runner",
    model="claude-opus-5-6",
    tools=[{"type": "agent_toolset_20260401"}],
)
environment = client.beta.environments.create(
    name="weather-env",
    config={
        "type": "cloud",
        "networking": {"type": "limited", "allow_package_managers": True},
    },
)
```

**The per-run call.** A *session* replaces the SDK client or `query(...)`. After creating it, your code sends events to it and receives events from it.

```python
session = client.beta.sessions.create(
    agent={"type": "agent", "id": agent.id, "version": agent.version},
    environment_id=environment.id,
)
```

The `version` key pins the session. Every update that changes the agent yields a new server-side version, so the choice of version decides which definition a session uses. Promoting a change or rolling it back is a matter of pinning a different version, with no deploy.

| Object | Python | CLI | curl |
| --- | --- | --- | --- |
| Agent | `client.beta.agents.create(...)` | `ant beta:agents create` | `POST /v1/agents` |
| Session | `client.beta.sessions.create(...)` | `ant beta:sessions create` | `POST /v1/sessions` |